Surveyors at a small architecture firm ask a chat assistant to render a site's elevation profile. The firm's remote server draws the picture, yet the assistant only ever talks about it secondhand, so the developer uploads each rendering by hand in a second request.

The MCP connector, a beta feature that lets the Messages API call tools on remote Model Context Protocol (MCP) servers, can carry those pictures itself. Send `mcp-client-2026-11-21` in the `anthropic-beta` header as the only MCP beta header on the request. On a model such as `claude-opus-5-6`, Claude then receives each image the tool returns, charts and screenshots included, and the response contains it too, unless the API leaves that image out. The versions `mcp-client-2026-09-15` and `mcp-client-2025-11-20` deliver no images, and pairing `mcp-client-2026-11-21` with another `mcp-client` header returns a 400 error. Connect only trusted servers, since images reach Claude uninspected.